**Which personal-setting changes in the Compliance API feed are just simple on/off values?**

I'm writing a parser for `GET /v1/compliance/activities` and want to handle the toggles with one code path.

Several entries in the `updates` array of a `claude_user_settings_updated` activity share one shape. These include `multimodal_pdfs_enabled`, `gdrive_enabled`, `google_drive_search_enabled`, `gmail_integration_enabled`, `google_calendar_integration_enabled`, `research_mode_enabled` and `computer_use_enabled`. Each has `current_value` and `previous_value`, both optional and either boolean or null, so your parser must tolerate missing fields.

```json
{"type": "gmail_integration_enabled", "previous_value": false, "current_value": true}
```

Of these seven, only `google_calendar_integration_enabled` is among the settings whose changes are currently recorded. The other six can still turn up, because older events may list other settings.